A bookkeeper's assistant prints the settings of a Claude Managed Agents deployment and finds a long string of letters and digits where he expected a price list. He needs to know what the string is and what kind of file it represents. The `anthropic_beta_deployments` data source of the Anthropic Terraform provider describes an embedded document at `items.initial_events.user_message.content.document.source.base64`.

This `base64` source has two read-only String attributes. `data` is the Base64-encoded document data, which is the long string he saw. `media_type` is the MIME type of the document, for example "application/pdf", and it tells him what format the encoded data is in. The document is part of a user message in `initial_events`, the events sent to each session immediately after creation. The other document sources are `file`, `text` and `url`.